Instance supersession is a pattern for MCP App widgets in Claude that keeps only the newest copy of a widget active when Claude calls the widget's tool more than once in a conversation. It combines an election key minted by the MCP server with the browser's `BroadcastChannel` API, so that earlier instances disable themselves. The pattern suits widgets that represent a single piece of state, such as a shopping cart or a dashboard.